Four executives at a manufacturing company travel constantly and should keep Claude on their phones, while the rest of the staff should not use the apps with work accounts. Renee, an owner on the Enterprise plan, looks for an allowlist.

The arrangement is built the other way around, because a custom role can't loosen an organization-wide Mobile app restriction. Renee leaves the organization at No restriction. She assigns a custom role with a restriction to a group holding everyone except the four executives. Then, on the Members page, she changes the role of each person in that group to Custom, which limits them to the access their custom roles give. Restricting by role requires Enterprise and isn't offered on Team plans.